# Worked example: listing the problems in a marketplace report

An administrator of a Claude Enterprise organization wants one line of output per problem in a zipped plugin marketplace. The tool is the Validate Plugin Marketplace Archive endpoint of Anthropic's Plugins API, which reports whether the archive would synchronize into claude.ai. Claude Platform (Claude Console) organizations and those with HIPAA readiness enabled do not have this API.

She uploads the `.zip` to `POST /v1/organizations/plugin_marketplaces/validate_archive` as `multipart/form-data`, in the `archive` form field, and saves the 200 response as `report.json`. Its top level has nine fields: `type`, `valid`, `total_plugin_count`, `ref`, `commit_sha`, `manifest_error`, `manifest_error_code`, `plugin_errors` and `plugin_warnings`. The last two concern individual plugins. This excerpt shows their shape, with placeholder text in `name`, `error` and `message`:

```json
{
  "plugin_errors": [
    {
      "error": "error",
      "error_code": "marketplace_sync_plugin_missing_manifest",
      "name": "name"
    }
  ],
  "plugin_warnings": [
    {
      "name": "name",
      "warnings": [
        {
          "error_code": "marketplace_sync_zipball_symlink_dangling",
          "message": "message"
        }
      ]
    }
  ]
}
```

The two arrays differ in shape. A `plugin_errors` entry, which stands for a plugin that a synchronization would skip entirely, is flat: `name`, `error_code` and `error` sit side by side. A `plugin_warnings` entry pairs `name` with a `warnings` array, and each warning keeps its text in `message` next to its `error_code`. Her `jq` commands follow that difference:

```bash
jq -r '.plugin_errors[] | "SKIP \(.name) \(.error_code): \(.error)"' report.json
jq -r '.plugin_warnings[] | .name as $n | .warnings[] | "WARN \($n) \(.error_code): \(.message)"' report.json
```

On the excerpt, the first command prints a SKIP line with `marketplace_sync_plugin_missing_manifest`, and the second prints a WARN line with `marketplace_sync_zipball_symlink_dangling`. A skipped plugin makes `valid` false, and a warning never does.